**Two-part question, sorry: which field marks my own tool as usable from Claude's scripts, and is that field enough on its own?**

The field is `allowed_callers`, and it is only half of the setup. For programmatic tool calling on the Claude API, where Claude's code calls your tools inside a code execution container, the same request must also list the code execution tool at version `code_execution_20260120` or later. In the Python SDK, the `tools` argument carries both entries:

```python
tools=[
    {"type": "code_execution_20260120", "name": "code_execution"},
    {
        "name": "lookup_order",
        "description": "Look up an order by ID. Returns a JSON object.",
        "input_schema": {
            "type": "object",
            "properties": {"order_id": {"type": "string"}},
            "required": ["order_id"],
        },
        "allowed_callers": ["code_execution_20260120"],
    },
]
```

Treat `allowed_callers` as guidance, not a security boundary. The API does not hard-block direct calls, so your client should still handle a direct `tool_use` for this tool.